A game studio's build engineer, Tomasz, wants suggested security fixes but dislikes tools that rewrite his working files while he's away from the keyboard. His habit is to clone the whole repository to a spare folder before letting anything touch it.

With the Claude Security plugin in Claude Code, the patch job already works on a separate copy. When Tomasz asks for patches for findings in a scan report, each patch is drafted in a scratch copy of his repository.

That separation isn't a guarantee, because an agent can still edit his own files by mistake. The check is short. When the patch job ends, he runs this in his checkout:

```bash
git status
```

Any file that appears as modified and that he didn't change himself deserves a look. Patch jobs in the plugin need Git, so the command is available wherever he can request patches.